**Q: Everything we've built on the Claude API runs in the default workspace. Now a second team is joining. Should I ask for a whole new organization for them?**

A workspace handles this inside the Claude Console organization that you already have. Every such organization has a default workspace, and an administrator can add more beside it, for example one for each team or one for each environment.

A workspace that you add can have its own members, its own spend limits, and its own rate limits. For the incoming team, create a workspace, make those people its members, and set limits that suit their project. Each request to Claude runs in one workspace, and the files and batches that a request creates stay in that workspace, so the new team's files and batches remain in theirs.